Twenty-four months is the starting figure that Anthropic's customer case study gives for creating and rolling out brand guidelines, and "just days" is the figure after the change. Agency onboarding shows a similar shift in the same list of results, moving from months to days. The company behind both reported reductions is brand.ai, whose brand management platform is powered by Claude.